**Questions and answers about the Affinity plugin for Claude**

*Where is the plugin listed?*
Its page is claude.com/marketplace/plugins/affinity in the Claude marketplace, and it is described there as a way to bring Affinity data into Claude.

*What information does it claim to make available?*
According to the listing, every email captured, every meeting logged and every relationship scored by the user's firm becomes available directly in the Claude conversation.

*Which tools relate to meetings?*
The tool list includes `get_meetings` and `get_meetings_for_entity`, along with `get_transcript_fragments` for transcripts.

*Is there a tool named for relationships?*
Yes, `get_relationship_strengths`. It appears alongside tools named for companies (`get_company_info`, `get_company_list_entries`), for people (`get_person_info`, `get_person_list_entries`) and for the user (`get_current_user`).

*What is offered for lists?*
Seven tools make up the list group. Six have the `get_` prefix: `get_lists`, `get_list_info`, `get_list_fields`, `get_list_field_dropdown_options`, `get_list_entries` and `get_single_list_entry`. The seventh is `create_list_entry`.

*Are fields covered outside of lists?*
Two tools are named for entity fields, `get_entity_fields` and `get_entity_field_values`. They are separate from the two list field tools, `get_list_fields` and `get_list_field_dropdown_options`.

*Do companies and people have matching tools?*
The names run in parallel. Each has an info tool and a list entries tool, so `get_company_info` corresponds to `get_person_info`, and `get_company_list_entries` corresponds to `get_person_list_entries`.